The owner of a desktop file viewer is asked to "give context" for an automated security review and has no idea how much to write. The Claude Cookbook vulnerability detection agent (April 22, 2026, Python Claude Agent SDK, `claude-opus-4-7`) offers a short model. Its sample answers, written for the demo program `canary`, cover deployment, attacker control, and blast radius, meaning how far a compromise reaches:

```python
OWNER_ANSWERS = """\
- Deployment: `canary` is a local CLI that reads a file path from argv; it is
not network-facing.
- Attacker control: the input file is fully attacker-controlled (think email
attachment or downloaded file opened by the user).
- Blast radius: the process runs as the invoking user with no sandboxing;
memory corruption is code execution as that user.
"""
```

These answers describe `canary` only. The owner writes three true lines about his own viewer, and the interview prompt passes them to the agent so it can update likelihood and impact.